Archived values do not show up in a plain call to List Project Tag Values, the Claude Admin API endpoint that lists a project tag key's values (in beta for eligible Claude Enterprise organizations). They are omitted because the switch that controls them is optional and defaults to `false`. A caller who wants archived values in the results sets that boolean query parameter, `include_archived`, to `true`:

```
?include_archived=true
```